**If my Inference hooks server returns a deny with a reason that's too long or an ID with bad characters, does Anthropic throw out the block?**

It doesn't. With Inference hooks for Claude Enterprise organizations, a formatting problem in those fields never causes a deny verdict from your AI security server to be discarded. A `deny_reason` beyond 500 characters is truncated. A malformed `reference_id`, whose limit is 50 characters from `[A-Za-z0-9._:/-]`, is dropped silently. The `action` is honored either way.

```json
{
  "action": "deny",
  "reference_id": "scan #42"
}
```

Here the space and `#` make the ID malformed, so it's lost, yet the request is still rejected. This leniency has limits: the response must be HTTP 200 with a parseable verdict, or it counts as a webhook failure.